**Is there a Claude plugin that handles social posting, and will it publish things without asking me first?**

Bolta for Social Media is a plugin listed in the Claude marketplace for that kind of work. Its listing says it plans, writes and schedules posts in your voice, keeps you posting every week with Bolta routines, and runs campaigns for launches. On the question of publishing unasked, the listing states, "By default nothing goes out until you say yes." Waiting for your approval is therefore the default behavior, so a drafted post should not be published before you have agreed to it.